A skill or custom command in Claude Code sometimes can't build its prompt, for example because its shell command fails. That failure used to end in exit status 0, and version 2.1.346 changed the status to 1. The new status applies to runs with text output or JSON output, and the command it affects is `claude -p`.